A technical writer at a mobile game studio is drafting an onboarding note for new analysts who will work with Amplitude data from inside Claude. She sorted the tool names by their first word and has three left over that share a prefix with nothing else.

Those three belong to the Amplitude connector for Claude, and they are spelled as follows:

```
query_amplitude_data
render_amplitude_chart
run_amp
```

Among the 24 tools on the connector's Claude marketplace listing, `query_amplitude_data` is the only one starting with `query_`, `render_amplitude_chart` is the only one starting with `render_`, and `run_amp` is the only one starting with `run_`. In her note she can give them their own row and point out that the first two spell out `amplitude` while the third shortens it to `amp`.